**Where the value of `ANTHROPIC_AUTH_TOKEN` comes from**

A cURL request that creates a session in the Claude Managed Agents beta and reads its credential from `ANTHROPIC_AUTH_TOKEN` needs an access token in that variable. You obtain one through an exchange: your workload presents its identity token and receives an access token in return. The exchange depends on earlier setup, namely configuring Workload Identity Federation with `workspace:developer`, which is its default scope.